"Never run shell commands" is the first line of the prompt for a museum's catalog-checking agent. The developer would rather remove the ability entirely than ask politely, while keeping file reading and searching.

The prebuilt tools in Claude Managed Agents, `agent_toolset_20260401`, cover file operations, bash, web search and more. They can be enabled all at once or configured one by one with `enabled: true/false`. This configuration turns everything on by default, then switches off three tools:

```json
{
  "type": "agent_toolset_20260401",
  "default_config": { "enabled": true },
  "configs": [
    { "name": "bash", "enabled": false },
    { "name": "web_fetch", "enabled": false },
    { "name": "web_search", "enabled": false }
  ]
}
```

If the curators later want the agent to consult online collections, a web tool can be enabled and narrowed instead of left wide open. The `web_search` and `web_fetch` entries can be restricted with `allowed_domains` or `blocked_domains`.